# Design note: `source` values in Claude Code settings

Administrators who configure Claude Code plugin marketplaces meet `source` values in three settings: `extraKnownMarketplaces`, `strictKnownMarketplaces`, and `blockedMarketplaces`. The objects written there are marketplace sources, which state where Claude Code gets a marketplace file. The same kind of object is generated automatically by `claude plugin marketplace add`. It is distinct from a plugin source, which belongs to a single plugin entry in `marketplace.json` and states where that one plugin is fetched.

## Plugins with no marketplace

Some plugins reach Claude Code without passing through any marketplace, and Claude Code uses a fixed name for each such origin.

| Name | Used for |
| :- | :- |
| `inline` | Plugins loaded with `--plugin-dir` |
| `builtin` | Built-in plugins |
| `skills-dir` | Plugins auto-loaded from `.claude/skills/` |
| `synced` | Plugins synced from your claude.ai account |

A marketplace can't take any of these four names. The name `claude-plugin-test` is off limits as well.

## The second role of `skills-dir`

The value `skills-dir` also shows up in the two policy lists, `strictKnownMarketplaces` and `blockedMarketplaces`, written like this:

```json
{"source": "skills-dir"}
```

This source value is valid in policy lists only, so it does not belong in `extraKnownMarketplaces`. It should not be read as a reference to a marketplace called `skills-dir`. That name is reserved, and it stands for the plugins that Claude Code picks up automatically from `.claude/skills/`.